**One of the skills from the k12-teacher-skills repo isn't doing what I thought it would. Where do I report that, and what details do the maintainers want?**

Report it by opening an issue on GitHub in anthropics/k12-teacher-skills, the repository for the agent skills included with Claude for Teachers. For a bug, the project's contributing guide asks you to include five things: the steps that reproduce the problem, the behavior you expected, the behavior you actually got, details of your environment, and any relevant logs or error messages. For example, if `k12-lesson-differentiation` produced something unexpected, you would describe what you did, what you thought it should return, and what it returned.